On his first day in a new lab, a research technician finds that a life sciences plugin has already been added to Claude. He has been told that it does many things, but nobody is around to explain what is in it or where to begin.

The plugin is Bio Research, and it has a command for this moment. Entering the following shows the available tools and helps the user get oriented:

```
/start
```

An overview is useful because Bio Research packs 10 MCP server integrations and 6 analysis skills into a single package, spanning literature search, single-cell analysis, sequencing pipelines and clinical trial design. After running `/start`, the technician can see which tools are available and choose the one that matches his assignment.